**A slow report loads out of sight**

A weather-data developer, Elena, has a map filling the chat area in Claude. She asks for a new forecast, and the new map turns up hidden in the conversation behind the old one. Her script downloads a large dataset before it connects.

Claude opens a new MCP App view (one rendered instance of the app's UI) for each tool call. A new view that supports `fullscreen` can replace an open full-screen view, but it must send `ui/notifications/initialized` within 15 seconds of when Claude starts to load it. Those 15 seconds include reading the `ui://` resource and loading the view. A view that starts later appears in the conversation, behind the full-screen view.

In the MCP Apps SDK, `app.connect()` sends that notification. Elena calls `await app.connect()` first and downloads the dataset afterward.